**Q: One of our engineers is in two groups. One group's custom role blocks a Jira tool, the other's allows it. The block wins, right?**

No, the allow wins. On Claude Enterprise plans, connector permissions are additive across custom roles, the same way capabilities are. When a member set to "Custom" receives more than one role through their groups, Claude takes the most permissive grant for each tool. A "Blocked" grant in one role therefore doesn't cancel an "Always allow" in another. The combined grant still has to fit under the organization-wide tool policy in Organization settings > Connectors, where the stricter value applies. To keep the Jira tool away from this engineer, either make sure none of their roles grants it or block it in the organization-wide policy, which caps the tool for all members.